Is there a read-only way to check one particular sign-in in the `ant` CLI for the Claude API? There is. Each sign-in lives under a named profile, and a developer who created one with `ant auth login --profile other-ws` can inspect it later without modifying it. The command is `ant profile get`, with the profile's name passed to the `--profile` flag:

```bash
ant profile get --profile other-ws
```